**Q: A teammate keeps mentioning Claude Code. Is it another chat window, like the Claude website?**

No. Claude Code is a command line tool, so you work with it in your terminal instead of a browser tab. It gives you access to Claude models directly from that terminal, and its purpose is to let you hand off complex coding tasks while you keep transparency and control over the work. You start a session by typing `claude` in a terminal window once the tool is installed. If what you need is a place for writing, research or analysis, the Claude apps on web, desktop and mobile are the better fit, while Claude Code is built for terminal-based development.